**Noticing edits to settings or skills files mid-session**

Settings files and skills files can be modified while a Claude Code session is running, and a hook (a shell command that Claude Code runs on an event) can react to that. The reaction can be narrowed to one type of configuration by setting the matcher to `skills`, `policy_settings`, `local_settings`, `project_settings`, or `user_settings`. Certain changes skip the hook, so it does not see every modification. The event to register under is named `ConfigChange`.